An Enterprise organization that uses custom roles can let some roles use Claude's browser extension while keeping it from others, since admins grant or withhold the capability role by role. Alongside that sits a single switch covering the whole organization, which Team plans have as well. Together, the per-role capability and the organization-level toggle are the two settings that control access to Claude in Chrome.